**Conversation branching: current limitation**

Branching a conversation from an earlier point isn't available in the new Claude experience, where Claude Cowork and chat are merged and there is no mode to choose. This is a current limitation of that experience. It affects Pro, Max, and Ultra accounts that the staged rollout has reached on web, desktop, and mobile, and Team and Enterprise plans where Chat and Cowork unified is turned on.